**Editing Notes on a Team Wiki Entry About Fine-Grained Tool Streaming**

An engineer drafted a wiki entry on fine-grained tool streaming, the Claude Platform feature that forwards a tool's input while Claude generates it, with no server-side buffering or JSON validation. The reviewer left four corrections.

*Draft: "On Google Cloud, check which offering you have before relying on it."*

Either offering works. Claude Models on Google Cloud comes as Anthropic managed and as Google managed, and both carry the feature through the Messages API for all models.

*Draft: "Support on Microsoft Foundry and Claude Platform on AWS is unclear."*

Replace this sentence. On each of those two platforms, the Messages API has the status Available for this feature, and the status covers all models.

*Draft: "The feature is eligible for zero data retention."*

The sentence drops a condition. Zero data retention (ZDR) eligibility on `/v1/messages` comes with a qualifier: restrictions apply to Covered Models. Keep the qualifier next to the word "eligible" every time the entry mentions ZDR.

*Draft: "These data handling statuses cover all our endpoints."*

The data handling terms name a single applicable endpoint, `/v1/messages`. For that endpoint the statuses are Eligible for HIPAA and Eligible for ZDR, the latter subject to the Covered Models restrictions.

The reviewer also asked for one addition. Readers who set `eager_input_streaming` to `true` on a user-defined tool and enable streaming on the request can receive partial or invalid JSON, and a `max_tokens` stop reason can cut a parameter off midway. The entry should tell them to accumulate the fragments and guard the parse.